**Q: I like running Code Mode hands-off in auto mode, but pushes make me nervous. How do I get asked for just those?**

Add an `ask` rule for the command. In Claude Code's experimental Code Mode, where Claude's JavaScript makes the tool calls, this gives you a prompt in auto or `bypassPermissions` mode. For commands that start with `git push`, save this in `~/.claude/settings.json`:

```json
{
  "permissions": {
    "ask": ["Bash(git push *)"]
  }
}
```

You are prompted only for the forms of the command that the rule matches, because Bash rules match command text. To test it, start a new session in auto mode in a repository with no remote and ask Claude to run `git push origin main`. A prompt for that command appears.